Before a feature ships, a product manager asks the company's lawyer whether the privacy policy must change and when. Nothing has been approved or filed yet, so there is only a description of the plan.

Direct query mode of the policy-monitor skill works from that description. The skill is part of the privacy-legal plugin in Anthropic's anthropics/claude-for-legal repository, and the mode runs when `/privacy-legal:policy-monitor` is given the proposed practice as its argument. It tells Claude to read the current policy commitments and the actual policy document, parse the proposal, and diff it against the policy on six points: data categories, purposes, third parties, retention, user rights and disclosure. The output marks items as covered, missing or conflicting. Each gap comes with suggested language, and the output includes a timing recommendation, which addresses the manager's question about when. The result is a draft for attorney review.